**`git-subdir` and partial clones**

`git-subdir` is the plugin source type in a Claude Code marketplace entry that installs one subdirectory of a git repository. It lets a plugin in a large monorepo install without downloading most of the repository's other files, on two conditions: the URL is `https` or SSH, and the git host supports partial clones.

```json
"source": { "source": "git-subdir", "url": "https://github.com/your-org/monorepo.git", "path": "tools/formatter" }
```